**Q: Coming from Claude Opus 4.1. Can I keep my file-editing tool definition on Claude Opus 5.6?**

Not if it's an older version. The only text editor tool version that Claude Opus 5.6 accepts is `text_editor_20250728`. Both the type and the name change from the `text_editor_20250124` definition, as this Python code shows:

```python
# Claude Opus 4.1
tools = [{"type": "text_editor_20250124", "name": "str_replace_editor"}]

# Claude Opus 5.6
tools = [{"type": "text_editor_20250728", "name": "str_replace_based_edit_tool"}]
```

Make sure that the name becomes `str_replace_based_edit_tool`, because updating the date in the type is only half of the edit. Then search your tool-handling code for the `undo_edit` command and delete whatever uses it, since that removal is also part of moving from Claude Opus 4.1.